Always-on thinking was one of the changes Anthropic listed when it announced its 5.6 models in the Claude changelog. The schema and streaming changes in that entry were said to apply to both new models, but the thinking change was attached to a single one. The model in which thinking is now always on is Claude Sonnet 5.6.